An engineering manager is drafting rules for how her twelve developers should configure their AI coding tool. She has found example files written by Anthropic staff and asks herself whether she can cite them as the recommended standard.

Those files come from anthropics/claude-code-playground, the GitHub repository of Claude Code setups, skills and demos kept by the Anthropic DevRel team. Its README rules out that use: "Nothing here is best-practice canon." It asks readers to treat the content as "here is what we did", not "here is what you should do".

For her draft, an entry can serve as a record of one setup that the DevRel team used. It cannot be quoted as Anthropic's advice on what a team ought to do, because the README explicitly declines to give it that status.